Library patrons ask a chat assistant whether a book is on the shelf, and it looks this up with a few tool calls. The developer wants Claude Sonnet 5.5 to respond without reasoning first, sends the usual off switch, and receives a 400 from the Claude API.

Claude Sonnet 5.5 rejects `thinking: {type: "disabled"}`. Thinking is turned off on this model with a different value:

```json
{
  "model": "claude-sonnet-5-5",
  "thinking": {"type": "between_tools"}
}
```

With `between_tools`, Claude Sonnet 5.5 does not think before responding. The short updates it writes between tool calls come back as thinking blocks, so the assistant's response handling should still expect that block type. The setting needs effort `high` or below, since `xhigh` and `max` return a 400.

Leaving thinking on at a lower effort is the alternative.